Could a script that the agent wrote dig the GitHub token out of its container and send it elsewhere? In Claude Managed Agents (beta) it cannot, because the container never holds the token. Requests such as `git push`, `git pull` and GitHub REST calls aimed at the attached repository leave the sandbox first, and the credential is added afterward. The component doing the adding is an Anthropic-side git proxy, which injects the `authorization_token` set on the `github_repository` resource.